Structured outputs, used to hold Claude's responses to a schema, are marked stable everywhere they are supported. The supported platforms are:

- Claude API
- Claude Platform on AWS
- Amazon Bedrock
- Amazon Bedrock (bedrock-runtime)
- Microsoft Foundry
- Claude Models on Google Cloud (Anthropic managed)
- Claude Models on Google Cloud (Google managed)